The Agent Requirement Document (ARD), drafted during discovery in Anthropic's forward deployed engineering (FDE) playbook, does three jobs according to the FDE team. It surfaces risks and dependencies early, so each gets an owner and time to be resolved alongside the build. Its draft hints at whether the scope is too narrow to scale or too wide to be technically feasible. By the end of discovery it serves as the working document from which agent design starts. The team notes that issues found only a week before go-live typically push the timeline out.